The Infor Industry AI for Claude plugin includes four components: m3-buyer, m3-customer-service-rep, m3-foundation and m3-production-planner. Three of them run the work of one role in Infor M3, namely the operational buyer, the customer service rep and the production planner. The remaining one, m3-foundation, answers single Infor M3 questions and actions for any role.